Everyone who uses the Claude for Government portal can reach the view named Account. Organization owners, along with tenant administrators (the short list of people who manage the whole deployment), can also open the view named Organization admin. The third view, Tenant, is listed for tenant administrators alone. Someone with access to more than one of these three views moves between them through the page footer link.